**How much a Managed Agents session has used so far**

The cumulative usage of a session in the beta Claude Managed Agents API, as it stands at one point in time, is reported through seven optional fields. Running time appears in `active_seconds`. Tokens are counted in `input_tokens`, `output_tokens`, `cache_creation` and `cache_read_input_tokens`. Cost at list rates is in `list_cost`, while `server_tool_use` covers server-executed tools. The object that holds these fields is `BetaManagedAgentsSessionUsageSnapshot`.